**How teams use monday.com, per its Claude marketplace listing**

monday.com, as its Claude marketplace listing describes it, serves teams of people and agents in two roles. As a task tracker and project tracking hub, it is used for planning campaigns and events, tracking milestones, dependencies and workload, managing approval workflows and request intake, and sharing status updates across projects and portfolios. As a CRM (customer relationship management system), it is used for managing leads, contacts and deals.